Memory stores that fail to mount are one cause of a stalled session in self-hosted Claude Managed Agents. The other cause to check is a missing worker, the process that runs tools such as `bash` and polls the session's environment. A session can therefore stall for a reason that has nothing to do with the worker, so look at whether its memory stores mounted as well.